**Q: Need a fast positive/negative check in Python. Where does the low-effort option go, next to `max_tokens`?**

It goes one level down, inside the `output_config` dictionary. A quick sentiment classification call with the Anthropic Python SDK looks like this:

```python
simple_response = client.messages.create(
    model="claude-haiku-5-5",
    max_tokens=1024,
    output_config={"effort": "low"},
    messages=[{"role": "user", "content": "Classify this as positive or negative"}]
)
```

The call pairs `claude-haiku-5-5` ($0.10 input, $0.50 output per 1M tokens) with `"effort": "low"` and a `max_tokens` of 1024. A two-way label is the kind of simple, speed-critical task that this model is meant for; for most other Claude API work, the default is `claude-opus-5-6`.